Whether two agents have the same network access in Claude Managed Agents (beta) depends on the environments they use. For `cloud` environments, whose sandboxes are Anthropic-managed Linux containers, the network setting belongs to the individual environment. A developer with several environments therefore has a setting on each one, and it holds one of two values: `limited` or `unrestricted`.